**I'm reviewing logs from our claude.ai tagging service, and some IDs begin with `chan_`. I thought I was dealing with projects. Did we hit the wrong resource?**

You didn't. A `chan_` ID is a project ID. claude.ai has classic projects and projects in the new projects experience, and for a project in the new projects experience, the `claude_project_id` field in a project tag endpoint response holds its `chan_` ID.

Upgraded projects fall into this group too, because upgrading a classic project creates a project in the new projects experience with its own ID. Make sure any validation you run on `claude_project_id` accepts these values. The project tag endpoints are in beta, with the header `ce-project-tags-2026-10-09`.